**Q: Porting our ZDR onboarding from Python to Java, and `access_type` isn't there. What's it called, and do I even need to set it?**

A: In the Java SDK for the Claude API, the user profile field is `accessType`, and PHP uses the same spelling. C# and Go use `AccessType`, and the CLI uses `--access-type`. When end customers apply to Anthropic for zero data retention (ZDR), step 3 is to create a user profile for each end customer with this field set to `application`. That value is the default. Creating the profile is only half of the step: you also attribute each request made for that end customer with the user profile's ID. Repeat both parts for every end customer.